A front-end developer is adding his React pages and custom hooks to an interactive architecture diagram and wonders what shade their boxes should be.

In Anthropic's Playground plugin, the code-map template describes playgrounds (self-contained HTML files with controls, a live preview and a copyable prompt) that draw a codebase as nodes and connections. Its light-theme palette puts React components, hooks and pages in the Client/UI layer, whose node fill is #dbeafe, also named blue-100. Because his pages and hooks fall under that layer, each one takes that fill. The template's own sample node shows where the value goes:

```javascript
{ id: 'api-client', label: 'API Client', subtitle: 'src/api/client.ts',
  x: 100, y: 50, w: 140, h: 45, layer: 'client', color: '#dbeafe' },
```

He copies this shape for each page or hook, changing the id, label, file path and position while keeping the color.